**The `ce-plugins-2026-09-01` beta header**

`anthropic-beta: ce-plugins-2026-09-01` is a header that the Claude API's List Plugin Marketplaces endpoint accepts but does not require. A Claude Enterprise organization may include it or leave it out. Leaving it out has one consequence: the request must then carry the `anthropic-version` header. A request that sends the beta header looks like this:

```bash
curl https://api.anthropic.com/v1/organizations/plugin_marketplaces \
    -H 'anthropic-beta: ce-plugins-2026-09-01' \
    -H "Authorization: Bearer $ANTHROPIC_API_KEY"
```